**Finding a finished background agent in Claude Code**

A background agent that had just finished used to disappear from Claude Code's list immediately. The July 14, 2026 release, version 2.1.208, kept completed agents visible until cleanup, and the place to see them was `/tasks`. Background sessions also lost two interactive entry points in that release, since neither the `/mcp` settings menu nor `/install-github-app` would open in them.